**Q: If a Claude Agent SDK run ends in an error, do I lose the cost numbers and the ability to resume?**

Usually not. Every result subtype, including the error ones, carries `total_cost_usd`, `usage`, `num_turns`, and `session_id`, so you can track spending and resume after an error.

Guard against two cases. First, a session crash can end with no result at all, or with an `error_during_execution` result whose cost fields may be zeroed and whose `stop_reason` is `null`. Second, the Python SDK types `total_cost_usd`, `usage`, and `model_usage` as optional, so confirm that they aren't `None` before you read them.